An administrator who replaced a Cloud Storage bucket this morning wants a date for decommissioning the old one. That date may not exist yet, because Enterprise Frontier Safeguards (EFS, beta, on Google Cloud's Agent Platform) lists an old resource as retired only after it stops using that resource for new data. The administrator retrieves the project's data controls, looks under `retired_buckets` (or `retired_keys` for a Cloud KMS key), and keeps the resource working until the time given in `expires_at`.